# Event-driven and search-driven access to Zoom recordings

An integration can reach a Zoom cloud recording by reacting to an event or by searching for it. The Zoom plugin, a partner-built Claude plugin in Anthropic's knowledge-work-plugins repository, describes one flow of each kind in its Recording & Transcription guide.

The first, the recording flow, has five steps and begins with the meeting itself. The meeting ends and the cloud recording processes. A webhook, which is an event notification delivered to the app's endpoint, then fires with the name `recording.completed`. The app responds by downloading the recording files through the API. As the last step it gets the transcript through the API, on the condition that transcripts are enabled.

The second, the MCP agent flow, has four steps and begins with an AI agent. MCP (Model Context Protocol) is the channel through which the agent uses Zoom tools. The agent invokes a search tool, and MCP searches meetings or recordings by context. MCP next retrieves transcript-capable recording details. The agent finishes in one of two ways: it fetches the transcript file, or it uses the summary context that was returned.

The flows differ in their trigger and in how they end. The recording flow is set off by a completed recording and ends with downloaded files. The agent flow is set off by a search and can end without any file being fetched.

The guide ties each flow to a purpose. For deterministic archival pipelines, it advises keeping the REST API and webhooks as the primary route. For AI-agent retrieval of summaries and transcripts through tool discovery, it points to the `zoom-mcp` skill.